`created_at` and `updated_at` are the timestamp fields on a group returned by the Claude API's List Compliance Groups endpoint (`GET /v1/compliance/groups`). The first gives the group's creation time and the second gives its last update. Both are RFC 3339 date-time strings, and either one can be null.

```json
"created_at": "2025-03-12T18:22:41.123456Z",
"updated_at": "2025-03-14T09:05:17.456789Z"
```